**Rolling back an uploaded plugin or skill**

When a new upload of a plugin or skill turns out to be bad, a Claude Team or Enterprise Owner can put members back on any earlier version, and the **Current** label follows to that version. Rolling back works only for items the organization uploaded; it isn't offered for one synced from a repository. The path in **Organization settings** runs through the item's **Version history**: open the earlier version's menu, choose **Revert to this version**, and confirm.